**Token endpoint URL or issuer identifier as the JWT audience in MCP**

Using the token endpoint URL as a JWT assertion's audience was permitted by RFC 7523 and is disallowed by RFC 10070. A Model Context Protocol (MCP) client signing an assertion therefore takes the `issuer` value from the authorization server's metadata and uses it with no other value beside it. Under MCP's OAuth Client Credentials extension, that issuer identifier is what fills the `aud` claim.